Canto's impact score is a metric that the company's engineering leaders developed and rolled out to measure productivity. CEO Wain Kellum told Anthropic that engineering was Canto's early adopter, and that across the global engineering team he saw a real disparity in how engineers used the tools and in their output. Early adopters in some cases reached 3X the output. Managers used the impact score to train and coach each engineering team on the best way to use skills and agents.